**Prompt cache hits dropped after changing effort or thinking type**

*Our messages are identical up to the latest turn, but cache hits fell once we began adjusting effort mid-conversation on the Claude API. I believed only message content affected caching.*

Settings count too. Both `thinking.type` and the top-level effort are part of the prompt that gets cached, so changing either one can make previously cached content stop matching. Pick values for both at the start and keep them for the whole conversation.

If you need more or less effort partway through, leave the top-level value alone and use per-message effort, which lets you change effort while keeping the cache.